After a project in claude.ai's new projects experience has been removed, some chats can still exist. A chat from an upgraded classic project illustrates this: its session may be deleted while the chat itself stays, and Get chat messages keeps returning its messages. Claude Enterprise organizations should count surviving chats among the content that the Compliance API's Delete project endpoint can leave; its response does not name the chats it affects.